**Locating an uploaded, plain-text or linked document**

If a document in a deployment's initial user message was uploaded earlier, its ID is in `file.file_id`. For plain text, the content itself is in `text.data`, and for a document that has to be fetched, the address is in `url.url`. The Anthropic Terraform provider returns these read-only strings through the `anthropic_beta_deployments` data source, beneath `items.initial_events.user_message.content.document.source`.

```text
source
  file
    file_id   # ID of a previously uploaded file
  text
    data      # the plain text content
  url
    url       # URL of the document to fetch
```